After a year of additions, the Claude Code plugin that Yusuf's game studio uses has become hard to navigate. New hires can't tell which pieces belong together or what the helper scripts need in order to run, and Yusuf has been asked to reorganize it.

The plugin-structure skill in Anthropic's plugin-dev plugin has two recommendations for this. The first is logical grouping: related components go together, so that test-related commands, agents and skills are kept with one another, and `scripts/` gets subdirectories for different purposes.

The second is documentation through README files at three levels. The README at the plugin root covers overall purpose and usage. Those in component directories give specific guidance. Those in script directories cover usage and requirements. Yusuf groups the testing pieces, splits `scripts/` by purpose, and writes a README for each level.